One asset listed on several platforms should be priced similarly on each, so the TRES Finance plugin for Claude Code asks Claude for a cross-platform price comparison. Related checks cover gaps in the hourly data, the widest max-versus-min swings for a single asset over the 24 hours, and manually overridden prices, which show a Price Source of "manual" and are to be listed. Claude also notes the export's date and how many unique assets are priced. The tres-report-analyzer playbook sets out these steps for the Asset Fiat Values report, `DAILY_ASSET_PRICING`.